Seeing `formatter is already at the latest version (1.0.0).` in Claude Code means that `claude plugin update` found no newer version of the plugin, and the exit code in that case is `0`. A plugin at its latest version can still produce exit code `1`, though: from v2.1.287, the update command may retry the plugin's unfinished dependency install, and a failed retry is reported as a failed update along with the reason.